Writing tests for a provisioning tool, Samuel needs to know every named reason that a bad-request response might carry when the tool changes the add-ons on a Claude Tag setup.

His tool calls Update Bundle Plugins (`POST /v1/organizations/claude_tag/bundles/{bundle_id}/plugins`), the beta Claude API endpoint that replaces the Plugins held by a Bundle. Six of its error codes come with HTTP status 400, each appearing in `error.details.error_code`:

- `bundle_attachment_not_supported`
- `bundle_on_call`
- `cmek_not_ruled_out`
- `cmek_operation_unsupported`
- `plugin_limit_exceeded`
- `plugin_not_available`

The last two concern what the update adds. `plugin_limit_exceeded` means the update adds an entry and the list would hold more than 200 distinct entries, and `plugin_not_available` means an added Plugin is not available to the organization. Samuel writes one test per code, plus a default case for the API's general HTTP errors.